**If Claude reads the case law for us, what exactly does it do, and what's left for the lawyers?**

Claude takes on the high-volume reading. It can quickly analyze large amounts of case law, statutes and legal commentary, and from that material it can do three things: identify relevant precedents, extract key legal principles, and summarize complex legal arguments.

The lawyers keep the higher-level work. Because Claude can significantly speed up the research process, legal professionals are free to focus on higher-level analysis and strategy development. If they need to check what Claude reports, prompt it to include accurate citations for every legal point it references, which makes the results easier to review and verify.